**Q: I assumed Claude Tag's guest setting only blocks the guest from getting answers. We invited one, and Claude went silent for the whole team. What happened?**

The `guest_policy` setting covers everyone in the channel for as long as a Slack guest is in it. The Claude Tag API (beta, Claude Enterprise only) accepts three values:

* `{"type": "allow"}` (**Full access** in claude.ai): Claude answers.
* `{"type": "restrict"}` (**Restrict**): Claude doesn't answer.
* `{"type": "channel_only"}` (**Channel only**): Claude answers using only the Bundles attached to that channel itself.

Your symptom matches `restrict`, which also applies when no level sets a policy. If `channel_only` isn't available to your organization, a request that sets it returns `400`.